**`users.list(email=...)` and `users.update()` in the Admin API**

`client.beta.organization.users.list(email=INVITE_EMAIL)` filters a Claude Console organization's members down to one address, and `client.beta.organization.users.update()` changes that member's organization role. Both are Admin API calls in the Anthropic Python SDK (`anthropic>=1.1.0`) and require an admin credential. Someone who has been invited but has not accepted is absent from `users.list()`, so the lookup below yields `None` until the invite is accepted. `INVITE_EMAIL` holds the person's address.

```python
teammate = next(iter(client.beta.organization.users.list(email=INVITE_EMAIL)), None)
if teammate is not None:
    teammate = client.beta.organization.users.update(teammate.id, role="developer")
```